**Q: Oops, I logged the wrong deadline in a matter's history last month using Anthropic's litigation-legal plugin. How do I get `/matter-update` to go back and fix that entry?**

The `/matter-update` skill does not edit past history entries, so the original stays as it was written in the matter's `history.md` file. A correction is made as a new entry that references the prior one and corrects it. For a wrong deadline, that means logging a fresh update that points to last month's entry and states the right date. Because the skill places the most recent entry at the top of `history.md`, the correction appears above the entry that it corrects.